**Adding display titles to a plain MCP enum**

Suppose a Model Context Protocol (MCP) single-select enum starts as a bare list of strings:

```json
{ "type": "string", "enum": ["p1", "p2"] }
```

Giving those values readable labels, while staying standards compliant under SEP-1330 (created 2025-08-11), requires removing `enum`. Every string becomes the `const` of an object that also has a `title`, and the objects go into a `oneOf` array:

```json
{
  "type": "string",
  "oneOf": [
    { "const": "p1", "title": "Urgent" },
    { "const": "p2", "title": "Normal" }
  ]
}
```

SEP-1330 does not reflect changes made after finalization; those belong to the current MCP specification.